**Q: Config shows no number for the thread read cap. How do I see the real one? (self-hosted Claude Managed Agents)**

Check the server's startup log for the `event read limit` line, which shows the value in effect. Your settings won't show it while `limits.max_event_read_bytes` is at its default of `0`, because the limit then depends on the container's memory limit.

Two reference points help you check what you find. A 6 GiB memory limit gives a read limit of 1 GiB, and a 10 GiB memory limit gives 2 GiB. The number is the most bytes of one thread's events that the server reads into memory, and a turn that reads a larger thread ends its session permanently. Look at the line again after you change the memory limit.